A tool runner program in the Anthropic Python SDK has five parts: the imports of `Anthropic` and `beta_tool`, a client, functions decorated with `@beta_tool`, a runner built by `client.beta.messages.tool_runner()`, and a `for` loop over that runner. The tool runner is a beta feature that executes the decorated functions when Claude calls them.

```python
from anthropic import Anthropic, beta_tool

client = Anthropic()


@beta_tool
def calculate_sum(a: int, b: int) -> str:
    """Add two numbers together.

    Args:
        a: First number
        b: Second number
    """
    return str(a + b)


runner = client.beta.messages.tool_runner(
    model="claude-opus-5-6",
    max_tokens=1024,
    tools=[calculate_sum],
    messages=[{"role": "user", "content": "Add 208 and 76."}],
)
for message in runner:
    print(message)
```